Rerun first, investigate second: that order applies when the connection test fails on a Claude Enterprise MCP tunnel client that should be using an HTTP forward proxy. The reason for the retry is that Anthropic's own deployments can cause a short-lived failure. Only a repeat failure sends you to the proxy's address, to the forward proxy settings, and to Tunnel client errors to look up the message. You recognize this case in the output of the client's `doctor` command by `FAIL` at the beginning of an `auth` line.